**Pull request thread: adjusting the Field monitor deployment for Claude Managed Agents**

Priya's team uses Field monitor, a Claude Managed Agents quickstart that produces a weekly brief on a technical field. She opened a pull request adding the stock deployment YAML and proposed a change to its budget.

```yaml
name: Weekly field digest
agent: "./agent.md"
environment_id: "./environment.yaml"
vault_ids: []
initial_events:
  - type: user.message
    content:
      - type: text
        text: |-
          Run your scan for the past 7 days and write this week's digest.
schedule:
  type: cron
  expression: "0 9 * * 1"
  timezone: America/Los_Angeles
budget:
  type: limit
  max_list_cost:
    currency: USD
    amount: "500"
```

**Priya:** Five hundred dollars looks high for a digest. I want to set `amount` to "20".

**Tomás:** That field counts cents. The stock "500" is a $5 cap, and "20" would be twenty cents. For $20 you would write "2000". Keep the quotes either way, since the value is a string.

**Priya:** Then "500" stays. Should I swap `environment_id` for a real ID?

**Tomás:** The quickstart puts a relative path there, `./environment.yaml`, the same way `agent` points to `./agent.md`.

**Priya:** When does it fire, and what tells the agent to begin?

**Tomás:** The five-field cron expression `0 9 * * 1` means Mondays at 9:00, and `timezone: America/Los_Angeles` makes that Pacific time. The opening prompt is under `initial_events`. It is one `user.message` event whose `content` list holds a `text` block asking for a scan of the past 7 days and this week's digest.

**Priya:** So if we reword the weekly request, we edit that text block.

**Tomás:** Yes, it lives in the deployment, next to the schedule.